Reading the raw JSON of each event in a Claude Managed Agents session, in the order the server has them, takes no API call for a Developer or Admin, the only roles with access to the Console session viewer. That listing is the **Events** tab of the viewer's Inspector side panel, and its **Deltas** view handles messages that streamed while the page was open. For details, metadata and cumulative cost charted against the budget, switch to the **Session** tab.